A yoga studio owner named Tomasz came looking for help with his sales deals, but most of his week in GoHighLevel goes to class calendars, invoices and social posts. He wonders whether a deal-focused add-on for Claude would leave all that out.

According to its listing in the Claude plugin marketplace, the Sales Pipeline for GoHighLevel plugin is broader than its name. It comes with all MakeBox tools for GoHighLevel, not only the ones for deals. The listing counts more than 700 actions, spanning contacts, conversations, calendars, workflows, invoices, emails, social posts, AI agents and more. For Tomasz, that means the calendar, invoice and social post areas he uses are named among those the plugin reaches. Its more-gohighlevel-tools skill is the one that reads or changes parts of GoHighLevel other than deals.